**Is being linked in the Verification Portal enough to be covered by the ZDR terms?**

*An admin accepted the Platform Zero Data Retention terms in our Claude API organization. I've been telling people that every linked organization is automatically included.*

That overstates it, since linking alone isn't sufficient. The single acceptance reaches a linked organization only when two conditions hold: the organization is set to **Customer use**, and it isn't HIPAA-ready. A linked organization that fails either condition falls outside that acceptance.

Go through your linked organizations against both conditions. For any organization on a cloud platform, ask your Anthropic account team to check the **Customer use** setting for you.